**Exchanging the code for tokens after authorization**

After a participant authorizes a Zoom App, the app still has to obtain tokens and unlock its full interface. The guest mode example in the Zoom plugin, published in Anthropic's `knowledge-work-plugins` repository, leaves the token exchange to the app's backend: it sends `code` and `state` in a JSON POST to the sample route `/api/auth/token` and then calls `showFullApp()`. Both values arrive on the Zoom Apps SDK event named `onAuthorized`.

```javascript
zoomSdk.addEventListener('onAuthorized', async (event) => {
  const { code, state } = event;

  // Exchange code for tokens on your backend
  await fetch('/api/auth/token', {
    method: 'POST',
    headers: { 'Content-Type': 'application/json' },
    body: JSON.stringify({ code, state })
  });

  // Upgrade UI to full access
  showFullApp();
});
```